**Q: I lead a support team, and other departments keep asking me what customers are complaining about. How does Kodif use Claude for that kind of question?**

Kodif, a customer support automation platform, uses Claude to turn unstructured support data into business intelligence. According to Anthropic's case study, Claude analyzes the content of tickets to identify trends, group similar issues into buckets, and surface emerging problems. That analysis helps support leaders understand patterns in real time and share insights with other departments, connecting customer issues to broader business decisions. The case study describes tickets as a window into operational, product, and business challenges that need attention.